"Sign out everywhere" (beta) on Claude Team and Enterprise plans reaches beyond the organization that triggers it. Sessions and trusted devices belong to the person's account, so signing a member out also signs them out of any other organization or individual plan they use. An admin should expect this wider effect before applying the action to a member who, for example, also belongs to a second organization.